Consider a support app on Claude Fable 5.2 that needs its order lookup tool called this turn. Forced `tool_choice` returns a 400 error on that model, and editing earlier turns would invalidate thinking blocks. The way through is to add text after the newest `user` turn that names the lookup tool, says the call is mandatory now, and asks Claude to start its reply with the call. Nothing earlier changes, so cache hits and thinking blocks hold. That added text is a mid-conversation system message, offered on some platforms only.